Turning network grants that earlier sessions received and used into standing access affects all future sessions of that kind of agent, and the case for it comes from the sessions that asked. So in the openshell-policy quickstart (anthropics/claude-quickstarts) the change is printed as a `policy.yaml` diff, already proved to stay within the signed access ceiling, for a human to read. A second look is needed at `git diff` before committing, since `--apply` recomputes the plan when it writes. The command is:

```sh
agentpolicy promote --profile <name>
```